**I'm pointing the Anthropic Terraform provider at Claude Platform on AWS. Do I still put `organization_id` in the provider block? And can I count on the workspace setting to limit what my credentials touch?**

On Claude Platform on AWS, and equally on Claude Models on Google Cloud (Anthropic managed), the provider block takes `workspace_id` in place of `organization_id`. That argument names the workspace the provider acts in. The workspace has to exist already when you run `terraform plan`.

Don't treat the argument as an access boundary, though. What your cloud credentials can reach is decided by your cloud's IAM, and `workspace_id` doesn't determine that reach.